# Briefing for Administrators: Deploying the Legal Builder Hub

**Subject.** The Legal Builder Hub plugin in Anthropic's claude-for-legal repository lets users install and update community legal skills from GitHub registries.

**Why it needs attention.** Community skills act with whatever access the installing user has, which includes client data, matter files and the team's playbook. The hub therefore handles installs and updates alike as trust decisions, backed by four layers: the allowlist, raw source display, heuristic scans and human approval on every occasion. According to the README, no single layer is enough by itself.

**The layer that administrators control.** The allowlist sits at:

```
~/.claude/plugins/config/claude-for-legal/legal-builder-hub/allowlist.yaml
```

It names the registries, publishers and MCP connectors permitted to community skills, and the installer checks it ahead of reading any third-party content. Two modes exist. The default, `permissive`, issues a warning when something is off-list. The other, `restrictive`, refuses off-list items and is the recommended setting for firm and enterprise deployments.

**How updates arrive.** Running `/legal-builder-hub:auto-updater` checks installed skills for updates. The updater pins to commit SHAs and not to tags, which are mutable. It displays the whole diff, with changes to hooks and MCP included, and each update needs its own explicit approval. Under its "Security posture" heading, the README says, "There is no auto-apply mode."

**Environment prerequisite.** The registry-sync agent, which watches registries for new and updated skills, can post to Slack only where a Slack MCP server has been configured. An environment without one still gets the digest, written to a file.